The user's initials or name in the lower left corner of Claude act as the account switcher for anyone who kept a personal account separate from a Team organization. Clicking there and selecting an account moves the user between the personal account and the Team organization. The two remain separate accounts, and data isn't shared between them.